**Q: As a statistician reviewing a draft made with Anthropic's clinical-trial-protocol skill, I'd like to know what its FDA template says on multiplicity. Does it cover secondary endpoints too?**

It covers both levels. Section 3, Objectives and Endpoints, of the FDA clinical protocol template in the anthropics/healthcare repository says that primary and secondary endpoints should be adjusted for multiplicity, the statistical issue that comes with testing several endpoints in one trial. A further condition applies to secondary endpoints: if a claim is sought for them, the statistical plan for multiplicity adjustment should be aligned with those objectives. The skill's README notes that generated protocols are preliminary and do not substitute for professional biostatistician review.